**Annotated response: the four top-level fields of effective organization settings**

Below is an abridged body from the Claude Compliance API endpoint `GET /v1/compliance/organizations/{org_uuid}/settings`, with the `api_keys` array left out of the sample.

```json
{
  "type": "effective_organization_settings",
  "organization_id": "91012d09-e48b-438e-a489-1bebfd8fa6f9",
  "settings": [
    {
      "name": "data_retention_periods",
      "type": "data_retention",
      "value": {"chat": {"type": "fixed", "timescale": "day", "duration": 90}}
    },
    {"name": "content_redaction_enabled", "type": "boolean", "value": true}
  ]
}
```

**`type`** labels the object as `effective_organization_settings`.

**`organization_id`** holds a bare UUID, equal to `uuid` in the organizations list. Activity Feed, chat, and project records use the same field name for an `org_`-prefixed form, which is not what appears here.

**`settings`** is a list of typed rows, each with `name`, `type`, and `value`. A row's `type` is one of `boolean`, `integer`, `string_list`, `provisioning_mode`, or `data_retention`, and it tells a parser what shape `value` takes. A `string_list` row such as `ip_allowlist_ip_ranges` might hold `["10.0.0.0/8", "203.0.113.0/24"]`. The set of rows differs between organizations. Settings governed by Anthropic policy, or not available to the organization, are omitted because its administrators cannot change them, so an absent row must not be parsed as "off".

**`api_keys`**, the fourth field, lists every Compliance Access Key configured for the parent organization. Querying a different linked organization returns the same list. One exception applies: a key for one organization lists only that organization's keys. Each entry gives `type` (`compliance_api_key`), `id`, `name`, `scopes`, the `is_active` flag, the `created_at` and `expires_at` timestamps, and `created_by_id`, which is the creating user's ID or `null`. No entry ever includes the key's secret value.